**Q: Planning a Claude agent that fills in web forms. Before I commit to the toolset classes in the Python SDK, how mature are they, and which API do they go through?**

They're in beta, and only select models support them. That applies to both the browser toolset class and the computer toolset class, which ship in the Python and TypeScript SDKs. They run the browser use tool and the computer use tool against a browser or desktop that you supply through a driver.

Requests go through the Messages API. In Python, you pass your toolset instance in `tools` to `client.beta.messages.tool_runner`, and the TypeScript equivalent is `client.beta.messages.toolRunner`. The supported models vary by platform, so confirm that your model and platform pairing is covered. Claude Sonnet 5.5, for example, is covered on every supported platform.